To quiet repeat notifications, a developer at a veterinary clinic chain hard-coded a mute list. Once someone accepts the risk on a failing Claude Enterprise security control, the control's ID goes on the list and the reminder bot ignores it forever.

That list can go stale. The Compliance API's Security posture endpoint, `GET /v1/compliance/organizations/{organization_id}/security_posture`, reports each control's present setting in `current_value`. If Anthropic rewords a current value, an accepted risk on that value is not in effect, even though nobody at the clinic changed a setting.

The bot should drop the fixed list and decide from each fresh response. It can mute a control only while its `status` is `failed_check_accepted_risk` or `attested_accepted_risk`; the `passed` rating includes every control with an accepted risk in effect. Saving `current_value` from each run lets the bot point out when the wording differs.